# Troubleshooting: Compliance API activities that show less than expected

These entries cover results from `GET /v1/compliance/activities` that look incomplete but match how the activity types are defined.

**Filtering on `design_project_viewed` returns nothing recent.** The type is retired, and Claude Design project content reads are no longer recorded. Any events you do find come from reads that happened while it was active. Their `surface` field tells you whether the read was a project open, a full-content read, a single-file read, a saved-version read, or an export request, and the actor on the event is the person who read.

**A configuration update lists only a few settings.** For `ghe_configuration_updated` and `gitlab_configuration_updated`, previous/new field pairs exist only for settings that changed in that update. Secret credentials never appear. The activity shows only whether they were replaced.

**A member asked several times to stop a Claude Design migration, but one record exists.** `design_systems_migration_stop_requested` is recorded only for an accepted request, at most once for each migration of projects to claude.ai artifacts.

**Publishing continued after a stop request.** A stop keeps the migration from starting further projects. It does not interrupt projects that the migration is already publishing.

**A failed group addition still left new people in the group.** `group_member_addition_failed` means the request to add members failed, yet some of the requested members may have been added before the failure. Treat it as a possible partial result and check the group's membership.

**A page is shorter than `limit`.** This can happen while `has_more` is `true`. Continue paging until `has_more` is `false`.